# Troubleshooting questions for the claude-quickstarts Modal demo

The Modal demo in anthropics/claude-quickstarts starts a Modal Sandbox for each managed-agent session when an Anthropic webhook arrives.

**Where does the output go?**
`modal app logs self-hosted-sandboxes` shows the webhook's lines. The Sandbox's own `[runner]` lines appear in the Modal dashboard under Apps -> self-hosted-sandboxes -> Sandboxes.

**How can a session be triggered for testing?**
Run `ant beta:sessions create` with `--agent`, `--environment-id` and `--initial-event`. The IDs are in `claude-lock.json`, where `ant apply` records them under the file that declares each resource. For instance, `jq -r '.resources["./environments/webhook-demo.yaml"].id' claude-lock.json` returns the `env_...` ID.

**Why does the runner log `failed to download skill`?**
This is expected by default. The skills API accepts only the environment key, and the demo keeps that key out of the Sandbox. The runner carries on without the skills.

**What does `REFUSED` mean?**
The work item had no per-session secret, which happens because some environments do not issue them. The webhook force-stopped the item. Setting `ALLOW_ENVIRONMENT_KEY_IN_SANDBOX=true` in the Modal secret runs such items with the environment key inside the Sandbox and brings skill downloads back. Use it only when every session in the environment trusts every other.

**A webhook delivery was missed. Is that session lost?**
No. A delivery is just a wake-up signal, and every delivery drains the whole queue, so the next one picks up what was missed.

**Which edits call for a redeploy?**
A change to either Python file does. A change to the Modal secret alone does not, as secrets are read at container start. To begin clean while iterating, run `modal app stop self-hosted-sandboxes` before redeploying.